Whether a Claude Agent SDK task finished inside its turn limit (`max_turns` in Python, `maxTurns` in TypeScript) shows in the `subtype` of the result message from `query()`. Completion within the limit produces `success`. Running out of turns produces a result followed by a raised error, which a try block should catch when the container needs a clean exit; that result's `subtype` is `error_max_turns`.

```python
import asyncio
import os

from claude_agent_sdk import ClaudeAgentOptions, query


async def main():
    try:
        async for message in query(
            prompt=os.environ["TASK_PROMPT"],
            options=ClaudeAgentOptions(max_turns=20),
        ):
            print(message)
    except Exception as error:
        print(error)


asyncio.run(main())
```